**Input validation pattern**

Input validation is a pattern for Claude Code plugin commands that checks a command argument against a regular expression in bash. The command-development skill of the plugin-dev plugin gives it in this form:

```markdown
Validate input: !`echo "$1" | grep -E "^pattern$" && echo "OK" || echo "ERROR"`
```

The `!` with backticks is the bash-execution syntax of slash commands, and `$1` is the first positional argument. `grep -E` tests the value against the pattern, and the line echoes "OK" on a match or "ERROR" otherwise.